"Can this ship? What has to happen first?" A reader gets both answers in two sentences near the start of the memo, just after the work-product header, date, scope and deployment model, together with package counts by classification, issue counts by severity and the approver's name. Top-of-memo flags, package blocks grouped by severity, a jurisdiction note, an outbound check where applicable and approval routing from the practice profile fill out the rest, in that order. This layout is the memo template of `/oss-review` in Anthropic's claude-for-legal ip-legal plugin.